One investigation serves all three student groups in a differentiated science lesson, and the support or challenge around it is what changes. Above-level students receive an extension prompt and a counter-argument or rebuttal prompt alongside their Claim / Evidence / Reasoning (CER) task. At-level students work from the existing lesson's worksheet, kept as is or lightly reformatted, and answer a standard CER prompt. Below-level students study the identical phenomenon with fading scaffolds, namely a structured observation sheet, a partial model template and a header-level CER sentence support. These tier features are specified by Anthropic's `k12-lesson-differentiation` skill.